**Which flags can I give `claude agents` so the background sessions I launch from it start with my configuration?**

The Claude Code 2.1.143 changelog lists two groups. `--add-dir`, `--settings`, `--mcp-config` and `--plugin-dir` are applied both to the dashboard itself and to the background sessions dispatched from it. `--permission-mode`, `--model`, `--effort` and `--dangerously-skip-permissions` set defaults for the sessions dispatched from the view. So directories, settings, MCP configuration and plugin directories reach the dashboard as well as its sessions, while permission mode, model, effort and the skip-permissions flag are described as defaults for dispatched sessions.